**Fixing a malformed task handle from an MCP server**

When Claude Code rejects a tool call with an error that starts `MCP server "<name>" returned a malformed task handle for tool "<tool>"`, inspect the identifier in your Model Context Protocol (MCP) server's task answer. A space, a character outside printable ASCII, or a length over 1,024 characters causes the rejection. Versions earlier than v2.1.332 allowed only 128 characters, which makes 128 the safe ceiling for a server that supports old and new versions alike. The field that these rules govern is the required `taskId`.